**Q: Claude 3.5 Sonnet prices at the prompt caching launch?**

Anthropic's announcement "Prompt caching with Claude" listed four prices for Claude 3.5 Sonnet, each per MTok (million tokens):

- Input: $3 / MTok
- Cache write: $3.75 / MTok
- Cache read: $0.30 / MTok
- Output: $15 / MTok

A cache write is the charge for storing content in the prompt cache, and a cache read is the charge for using content that has already been cached. The announcement gave Claude 3.5 Sonnet a 200K context window and described it, at that time, as Anthropic's most intelligent model to date.